**Q: Zoom Meeting SDK, Windows. What do the connection quality calls return?**

They all return a `ConnectionQuality` enum value. The service quality example in the Zoom plugin for Claude (`partner-built/zoom-plugin` in Anthropic's `knowledge-work-plugins` repository) lists seven values. The first means the connection status is unknown, and the remaining six run from very poor to excellent:

```cpp
enum ConnectionQuality {
    Conn_Quality_Unknown,    // Unknown connection status
    Conn_Quality_Very_Bad,   // Very poor quality
    Conn_Quality_Bad,        // Poor quality
    Conn_Quality_Not_Good,   // Not good quality
    Conn_Quality_Normal,     // Normal quality
    Conn_Quality_Good,       // Good quality
    Conn_Quality_Excellent,  // Excellent quality
};
```

The same enum is used for video, audio and screen sharing, so `GetVideoConnQuality`, `GetAudioConnQuality` and `GetSharingConnQuality` all report on this one scale.